To get a reorganized version of an agent's saved memory in Claude Managed Agents, the agent's earlier sessions can be reviewed together with its memory store in a search for patterns. Anthropic calls this process dreaming. The company introduced it in research preview on May 6, 2026, and describes it as extending the memory feature.